**Q: I've built comps for years and always preferred medians and quartiles to a plain mean. Does Anthropic's comps-analysis skill take that side too?**

Yes. The comps-analysis skill in Anthropic's financial-services repository holds, under its principle "Statistics show patterns," that the median and quartiles reveal more about a peer group than the average does. Its output checklist, run before a comparable company analysis is delivered, requires at least 5 statistics: Max, 75th percentile, Median, 25th percentile and Min. The skill's formula reference gives an Excel function for each:

```excel
=MAX(range)              // Maximum value
=QUARTILE(range, 3)      // 75th percentile
=MEDIAN(range)           // Middle value
=QUARTILE(range, 1)      // 25th percentile
=MIN(range)              // Minimum value
```

The average is not among the five that the checklist names.